"I wrote the rules, but how do I know the agent obeys them?" asks Hana, who maintains a mobile app repository. Her `.claude/skills/steward/SKILL.md`, the file that sets PR Steward's behavior for everyone in a repository, contains this line:

```markdown
- Leave comments from human reviewers to the author.
```

PR Steward is the agent that pushes fixes to GitHub pull requests, and a test pull request shows whether it follows the file:

1. Open the test pull request after the file reaches the default branch.
2. Look for the `claude-pr-steward-watching` label. If it doesn't appear by itself, comment `@claude steward`.
3. Once the label is on, ask a teammate to leave a review comment.

Because Hana's rule leaves human reviewers' comments to the author, PR Steward should push no fix for that review comment.